Before recommending an AI vendor to her board, a hospital strategy director wants to know whether the company intends to stay in her industry or treats it as a side project. Anthropic states its position on the Claude healthcare solutions page, under the heading "Your partner in better care." Anthropic says it is investing in healthcare for the long term and points to three things. The first is a dedicated healthcare team. The second is an expanding network of data partners, with Function, HealthEx, Apple Health and Android Health Connect named as examples. The third is what Anthropic calls "capabilities that grow with you." The director can report these to her board as Anthropic's own stated commitment.